Developers at Kenji's insurance software firm don't hold cloud credentials of their own for Claude Code. They reach the cloud provider with an Enterprise Admin Console sign-in. One group is on Microsoft Foundry, another on Amazon Bedrock with the Mantle endpoint, and a third on Google Cloud's Agent Platform. Kenji must pick a group to pilot scripted, batched tool calls.

The feature to pilot is Code Mode, an experimental Claude Code feature in which Claude writes JavaScript that makes several tool calls in one step. With an Enterprise Admin Console sign-in, the list of workable providers narrows to two: Agent Platform, or Amazon Bedrock without the Mantle endpoint. The Agent Platform group qualifies. The Foundry group doesn't, and neither does the Bedrock group while it uses Mantle. As with any cloud provider, the pilot machines need Claude Code v2.1.331 or later.